A token generated in one AWS region and sent to Claude in Amazon Bedrock in a different region will not work if it is of the short-term type. The same type can also expire before its 12-hour ceiling, because it ends when the AWS session that generated it ends. What it may do matches the generating IAM identity's permissions. These rules describe the short-term bearer token, one kind of Amazon Bedrock API key.